Quoting a fixed fee to a garden-center chain means knowing costs first, so a freelance developer totals up a planting-guide generator that runs on Claude Opus 4.6. Prices are given per million tokens (MTok):

| Item | Price / MTok |
| :-- | :-- |
| Input | $5 |
| Output | $25 |
| 5-minute cache write | $6.25 |
| 1-hour cache write | $10 |
| Cache read | $0.50 |

Suppose the job uses 2 million input tokens and 400,000 output tokens with no prompt caching. Input comes to $10 and output to $10, for $20 in total. Sending the same requests through the Batch API takes 50% off both input and output, which brings the job to $10.

If prompt caching is added, the quote needs separate lines, since both cache write rates on Claude Opus 4.6 exceed the $5 input price while reads cost only $0.50.